A hotel group wants a morning summary of what nearby hotels charge today. The developer copied an agent definition from a code-review project, where web access was turned off, so the agent has no tool for looking up current rates.

A Claude Managed Agents job that reads live web data needs the agent's `web_search` and `web_fetch` tools set to `enabled: true`. Both belong to the built-in `agent_toolset_20260401` and are switched in its `configs` array. With the TypeScript SDK (beta namespace):

```typescript
const agent = await client.beta.agents.create({
  name: "Rate Watcher",
  model: "claude-opus-5-6",
  tools: [{
    type: "agent_toolset_20260401",
    default_config: { enabled: true, permission_policy: { type: "auto" } },
    configs: [
      { name: "web_fetch", enabled: true },
      { name: "web_search", enabled: true },
    ],
  }],
});
```

The environment matters too: under `limited` networking, these tools reach only hosts listed in `allowed_hosts`. Jobs that don't need the web keep both tools off.